To see a list of batch transcription jobs on Zoom, a client can pass the query parameters `state`, `page_size` and `next_page_token`. The response holds two keys, `jobs` and `next_page_token`. The endpoint behind this listing is `GET /aiservices/scribe/jobs`, part of Zoom AI Services Scribe and documented in the API reference that the partner-built Zoom plugin in Anthropic's knowledge-work-plugins repository includes with its scribe skill.